**Q: In what order does privacy-legal's use-case-triage run its checks?**

The use-case-triage skill in Anthropic's anthropics/claude-for-legal repository (privacy-legal plugin) first clarifies the activity if the description is vague. It then runs three checks in sequence. The house trigger check comes first, applying the company's own configured criteria for when a privacy impact assessment (PIA) is needed. The mandatory DPIA (data protection impact assessment) check is second, and it applies if GDPR is in the company's regulatory footprint. The privacy policy conflict check is last. After those checks, the skill outputs one classification: PROCEED, PIA REQUIRED, DPIA MANDATORY or STOP.